Late in a long refactoring session, Mireille wanted some calm background music but knew that opening a music site would end in twenty minutes of picking playlists. She was already in Claude Code and preferred to stay at the keyboard.

Claude Code has a command for it: `/radio` opens Claude FM, a lo-fi radio stream, in your browser.

```
/radio
```

The next day she was running Claude Code on a machine that had no browser available. The command still helped, because in that case `/radio` prints the stream URL. Mireille copied the printed address and opened it on another device. As with every Claude Code command, she typed it at the very start of her message so that it was recognized as a command.